While reading traffic logs for a regional theater's ticketing site, Kwame wants to tell visits by an AI agent from visits by people, so the theater can decide how to handle them.

Claude Duet, Anthropic's agent that can book things and browse on a user's behalf, is designed to identify itself as an agent. As of Anthropic's December 10, 2026 update, Kwame has two signals to work with. Requests sent by Claude Duet's web browser include a distinct User-Agent header. Anthropic also publishes the public IP addresses that Claude Duet browses from.

Anthropic provides both so that sites can recognize the agent and decide how to treat it. The company says it will keep refining how Claude Duet identifies itself.